**`stop_reason` after a compaction request**

`stop_reason` tells you what to do with the response to a server-side compaction request, the Claude API beta call (header `compact-2026-09-04`) that asks Claude to summarize a conversation.

| `stop_reason` | Action |
|---|---|
| `"compaction"` | Use the compaction block, which holds the summary. |
| `"max_tokens"` | The summary was cut off. Send the summary request again with a larger `max_tokens`. |
| Anything else | Leave the conversation as it is, and ask again after the next response. |

If the same reason returns again, Anthropic's documentation lists what to do for each one.